# Why old plugin tool approvals come back

After an administrator of Claude Desktop on 3P removes a restriction, for example a `"blocked"` value on a plugin server's tool, Claude can return to using approvals that users granted before the restriction. Administrator settings suspend these approvals without erasing them from the device. The approvals in question are the ones saved with **Allow for all tasks**, which users themselves remove on the plugin's page under **Plugins**.